**Our error handler strips the thinking blocks and resends. The retry works, so isn't that a reasonable safety net?**

Only if you record what you stripped. Strip-and-retry without a record is a known cause of chain-check failures in Claude API preserved thinking. The chain check links every `thinking` block to its predecessor, and it reports `predecessor_missing` or `predecessor_reordered` when a block has been removed from the middle or the order has changed.

A forced strip needs two properties. It must be deterministic, so the same history always loses the same blocks. It must also be recorded, so later requests replay the strip identically. Whatever thinking remains should still be a contiguous window of the original blocks, with removals at the front or the back and none in the middle.